An organization's Anthropic Contact and Anthropic's Sales team are the two routes for migrating off a seat-based Claude Enterprise plan. A customer with Standard and Premium seats that wants the current usage-based billing model reaches out to either one, and Sales can be reached at claude.com/contact-sales. Keeping the seat-based model is possible only until the next contract renewal.